**Keep only your organization ID and restrictions on disk: effect on crash reports**

Turning on **Keep only your organization ID and restrictions on disk** in the Enterprise Admin Console stops Claude Desktop (2.7032.0 and later) from sending crash reports to Anthropic, even while **Block essential telemetry** is off. The change starts at the first launch after a device trims its stored configuration copy; an app that is already running keeps sending crash reports until it relaunches. Error stack traces and performance timings still leave the device while **Block essential telemetry** is off. For support, administrators collect logs from affected devices themselves.